# Deciding Which Citations to Check in litigation-legal Output

The Litigation Counsel Plugin (`litigation-legal`) in Anthropic's claude-for-legal repository sorts citations into tiers so that verification time goes where it matters. A reviewing lawyer can work through three questions.

**Was a research tool connected?** If not, every citation carries the `[verify]` tag, and the reviewer note above the deliverable records that sources weren't verified. The plugin functions with or without a research tool, but its README says to connect one first, because the citation guardrails depend on it and the plugin then handles more of the verification.

**Does the citation carry a source tag?** A citation retrieved through one of the four legal research connectors is tagged with its source and can be traced back. CourtListener supplies U.S. court opinions, PACER dockets and citation verification. Trellis supplies a state trial court dataset of dockets, rulings, verdicts, and analytics on judges and opposing counsel. Everlaw reaches the user's own eDiscovery projects. Aurora gives read-only access to Consilio ediscovery and cites every record to source.

**Is it tagged `[verify]` or `[verify-pinpoint]`?** Those tags mark a citation that came from the model's knowledge or from web search. Check it against a primary source before anyone relies on it.

The claim-chart skill is one place where many citations appear at once. It builds either a patent claim chart (infringement, invalidity or review) or a civil element chart for any cause of action or defense. The chart maps element by element, pin-cites every cell and detects gaps, and the skill ships with a library of cause-of-action templates.

Whatever the tag, each output remains a draft that a lawyer reviews, verifies and decides on.